**My agent's own model is current, so model retirements can't touch its scheduled deployment. Correct?**

Not quite. A Claude Managed Agents scheduled deployment (beta) breaks when a retired model is used by the deployment's agent version, by its advisor, or by an agent that it lists, so all three need checking. The next scheduled trigger then records a run with `error.type: "unknown_error"` and pauses the deployment. Claude Platform on AWS behaves differently: the deployment stays active, and every scheduled trigger records a `session_creation_rejected_error` run until you update the agent and move the deployment to the agent's latest version. You make that move by updating the deployment with the same agent ID in `agent`.